**How `EnvironmentWorker` fills in the root lists**

`EnvironmentWorker`, the end-to-end SDK worker for self-hosted Claude Managed Agents environments (beta), updates two `AgentToolContext` options on its own. The session's memory store directories go into `allowed_roots` (TypeScript: `allowedRoots`; Go: `AllowedRoots`), the extra directories that file tools can reach. Stores attached with `access: "read_only"` also have their directories placed in `read_only_roots` (TypeScript: `readOnlyRoots`; Go: `ReadOnlyRoots`), where `write` and `edit` refuse paths. Neither list restricts `bash`, because both are guardrails for the file tools only.